Token budgets first appeared in Anthropic's Ruby SDK on 2026-04-16, well before session budgets, which were added on 2026-08-07 in version 1.61.0. The April release also introduced user profiles under the name `user_profiles`. Ruby developers looking for the first release with either token budgets or user profiles will find both in version 1.35.0.